Resembling someone else's plugin, publisher, connector, or well-known brand doesn't prevent a Claude plugin directory submission, but an Anthropic reviewer must read the version before it can go live. Three values in the `plugin.json` manifest are examined for this: the name, `displayName`, and `author.name`. The validation report can title the hold **Name matches a known brand** or **Name may be confused with an existing listing**. For a confusable `author.name`, the title is **Publisher name may be confused with another**.